**`gateway.yaml` in the Claude apps gateway AWS Terraform example**

`gateway.yaml` is the gateway configuration file that the Claude apps gateway AWS Terraform module (anthropics/claude-code) reads from its parent directory. It has to exist and be fully filled in before the module is applied. From the `terraform` directory, it is created by copying the template:

```bash
cp ../gateway.yaml.example ../gateway.yaml
```

Every `REPLACE_ME` placeholder must then be replaced, because a Terraform precondition enforces that none remains. The file is gitignored, and the version committed to the repository is the template `gateway.yaml.example`.